**Q: I help run an MCP Interest Group. How much does the Governance Working Group control what we do from week to week?**

It sets the framework and leaves operations to you. The MCP Governance Working Group defines the governance framework that all Working Groups and Interest Groups in the Model Context Protocol project inherit, which includes the charter template, decision rights, and meeting requirements. Inside that framework, each group runs its own meetings, prioritisation, and member coordination, and those internal operations are out of the Governance Working Group's scope. It does coordinate with other groups on governance processes that affect them. When your Interest Group has a governance question, route it to the Governance Working Group.